# Worked example: two async jobs and an interrupting user

A coding agent on `claude-opus-5-6` uses async tools on the Claude Messages API. Claude called `run_tests` (`toolu_01`) and a build tool (`toolu_02`), and the application answered both with `status: "running"`. Claude then called the `wait` tool (`toolu_03`), which the application leaves unanswered until something happens.

The user now types a question. At that moment the test job has two unsent outputs, a progress line and its last line. The build is still going. The application stops holding `wait` and sends this message:

```json
{
  "role": "user",
  "content": [
    {
      "type": "tool_result",
      "tool_use_id": "toolu_03",
      "content": "A result arrived. If a message from the user follows that you have not answered and it needs a tool call, make that call now. Otherwise write your reply in a response with no call, even if you can only say that the work is still running. Do not call wait in that response."
    },
    {
      "type": "tool_result",
      "tool_use_id": "toolu_01",
      "content": "Job 12: 120 of 228 tests done so far. FAILED test_login\nJob 12 has finished."
    },
    { "type": "text", "text": "How is the build going?" }
  ]
}
```

The first block answers `wait`. Because `toolu_02` remains running, the application follows Anthropic's recommendation and appends a space plus the reply instruction to `A result arrived.`

The second block is a late result, linked to the original test call by its `tool_use_id`. Only one result per call fits in a message, so both outputs share a block, separated by a line break. A joined block takes the `status` of its newest output. Here the newest is final, and a final result can omit the field. Joining is fine for these two late outputs, but a late output is never joined to the call's first running result.

The two result blocks could swap places. The user's text has to come after both.